# Worked example: applying the IMAP UID migration inline with Bun

A developer running the email-agent demo from the anthropics/claude-agent-sdk-demos repository wants its database to store IMAP UIDs, the identifiers that an IMAP mail server has for messages. The demo allows three routes for running a migration: the SQLite CLI, an inline Bun script, or a TypeScript file. This developer has Bun and doesn't want to add a file, so the inline route fits.

The whole script is passed as one quoted argument to `bun run -e`:

```bash
bun run -e "
import { Database } from 'bun:sqlite';
import { readFileSync } from 'fs';

const db = new Database('database/emails.db');
const migration = readFileSync('database/migrations/add-imap-uid.sql', 'utf-8');
db.exec(migration);
console.log('Migration complete!');
"
```

Step by step, the script does the following:

1. It imports `Database` from `'bun:sqlite'` and `readFileSync` from `'fs'`.
2. `new Database('database/emails.db')` opens the email database.
3. `readFileSync` loads `'database/migrations/add-imap-uid.sql'` as `'utf-8'` text.
4. `db.exec(migration)` runs that SQL.
5. The last line prints `Migration complete!`.

Afterward the `emails` table has an `imap_uid` column. Its purpose is to let the demo star, archive or mark a message as read through a direct IMAP operation, with no search for the message beforehand. Lookups for those IMAP operations also perform better because `imap_uid` is indexed. Emails stored before the migration have `NULL` in the column, and newly synced emails receive their UIDs.